A board member tells Kwame, the company's head of finance, that one year of growth data says little and asks for the longer picture. Kwame has a 2025 chart of revenue against the economy that Claude Cowork built, and older presentations sitting in an archive folder.

He can extend the comparison with a follow-up prompt in the same Claude Cowork conversation. If older board decks exist, Claude reads those too and builds a multi-year comparison. Kwame tells Claude where they are and what trend he wants:

```
I also have 2024 and 2023 board decks in the archive folder. Pull those and extend the chart to show a 3-year trend of our growth vs the economy.
```

Claude reads the archived decks and extends the chart across the three years. Kwame opens one of the original decks to confirm that the extracted revenue matches the slide.